**Any way to list the sources an answer cited?**

*Claude searched the web during a Cowork session and its reply had source citations. I want to extract them from the transcript.*

The Claude Compliance API doesn't return them for local sessions, meaning sessions that ran on a user's machine. Citation metadata on `text` blocks is omitted, including the source citations on an answer that draws on web search results. The text of the answer is returned, and the block is flagged with `truncated` set to `true`. On such a block, the flag can reflect the removed citations, so don't read it as proof that words were cut. The search query remains available in the `input` of the web search tool call. Local session endpoints are limited to Claude Enterprise organizations.